`max_uses_exceeded` and `prompt_too_long` both report a limit that was reached by the Claude API's beta advisor tool, which connects an executor model to an advisor model. The first refers to the `max_uses` cap on the tool definition: the turn has used it up, and any further advisor call in that same turn gets the same error. The second refers to size: the conversation transcript exceeded the advisor model's context window. Both appear as the `error_code` of an `advisor_tool_result_error`.